Paid campaigns need a look every day, to check budget pacing and catch anomalies and disapproved ads. Channel performance is a weekly matter, when underperformers get paused and winners get scaled. Refreshing ad creative and testing new variants happens bi-weekly. These are the short-interval tasks of the continuous optimization cadence in the performance-report skill, which Anthropic publishes in its Marketing plugin.